Remote Control and self-hosted environments are different Claude Code features. Remote Control lets developers use a phone or browser to continue sessions running on their own machines. Those sessions end when the machine stops running the session, and they are tied to the user who ran `claude`. Self-hosted environments instead run sessions on shared infrastructure that a platform team operates, and any user can use them.